**`proxy.url`, `token_file`, and `drain_timeout` in the reference tunnel client**

`proxy.url` tells the tunnel client of a Claude Enterprise MCP tunnel where the stack's proxy is, and the reference Docker Compose config pairs it with `allow_non_loopback: true`. `relay.token_file` is the path of the connect token. In `config/tunnel-client.yaml` they look like this:

```yaml
relay:
  tunnel_id: ${TUNNEL_ID}
  token_file: /etc/tunnel-client/connect-token
proxy:
  url: http://mcp-proxy:8080
  allow_non_loopback: true
drain_timeout: 60s
```

`${TUNNEL_ID}` stays exactly as shown. Once this file and `config/mcp-proxy.yaml` both exist, run `chmod 644 config/*.yaml`.